**Q: Temporary ban in claude-tag-plugins: what triggers it, and what's off limits?**

A Temporary Ban is level 3 of the four enforcement levels in the anthropics/claude-tag-plugins Code of Conduct. It is for a serious violation of community standards, including sustained inappropriate behavior. For a specified period of time, the person is banned from any sort of interaction or public communication with the community. During that period, no public or private interaction with the people involved is allowed, and that includes unsolicited interaction with those enforcing the Code of Conduct. Violating these terms may lead to a permanent ban.